**`ReActAgent.from_tools` in the multi-document agents recipe**

`ReActAgent.from_tools` builds each per-document agent in the Claude Cookbook recipe "Multi-document agents" (LlamaIndex, Python, published March 2, 2024). It receives that document's list of query engine tools, the Claude Opus 5.5 `llm` object and `verbose=True`. These lines run once per document, after `agents = {}` has been defined:

```python
from llama_index.core.agent import ReActAgent

agent = ReActAgent.from_tools(
    query_engine_tools,
    llm=llm,
    verbose=True,
)
agents[wiki_title] = agent
```

The `agents` dictionary ends up keyed by document title.